**Suggesting what to ask next**

Students using Arjun's tutoring app often stall after the first answer and do not know what to type. He added a fixed list of starter questions, but they rarely match the topic under discussion. The app runs on the Claude Agent SDK for TypeScript.

Version 0.2.47 of the SDK added the `promptSuggestion()` method on `Query`, the interface for a running query. It requests prompt suggestions based on the current conversation context, which a static list cannot reflect.

```ts
promptSuggestion()
```

Arjun can call the method on the student's `Query` object after an answer and show the result near the input box. A student working on fractions then gets suggestions drawn from that conversation. The method requires version 0.2.47 or later of the TypeScript SDK.